**Our private keys never leave our servers. Is proxy spoofing off the table?**

I run a Claude Enterprise MCP tunnel and assumed the certificate check settles this.

**Answer:** No, the tunnel's TLS session doesn't stop impersonation, and two of the three ways in need no key. Any of these lets an attacker run a proxy that Anthropic trusts and read your requests, including OAuth tokens:

- **Connect token plus setup token:** the attacker adds their own certificate authority (CA).
- **Connect token plus a private key:** either your CA's key or your server certificate's key works.
- **An Owner's account:** an Owner or Primary Owner can create both tokens, so their claude.ai session alone is enough.

Revoke the setup token after setup, and treat exposure of any of these sets as a compromise.